Code execution and file creation exposes Claude to the risk of being tricked, through instructions hidden in files or websites, into leaking data, but the risk has a boundary. Claude can only be made to leak data that it has access to in a conversation via an individual user's prompt, project, artifacts or activated connections. Team and Enterprise owners can keep those four channels in mind when deciding how to configure the feature for their organization.